A help desk lead at an accounting software vendor is drafting the staff announcement for a Claude lockdown in Slack and writes, "Claude will stop replying in all private chats." The developer checking the draft has to correct that line.

The steps that turn Claude Tag off by default (switching off **Enable Claude Tag in Slack**, turning on read-only mode, and clearing stored `enabled: true` values with the Claude Tag API, a beta for Claude Enterprise organizations only) treat the two kinds of direct message differently. Group direct messages are affected: Claude is turned off in them. One-to-one direct messages aren't covered by these steps.

If the vendor wants to limit one-to-one conversations as well, that is separate work. "Limit Claude Tag to specific channels" in the Claude Tag documentation explains it: https://claude.com/docs/claude-tag/admins/restrict-access#limit-claude-tag-to-specific-channels.